`next_page` is the response value that a cURL user passes back to continue through a Usage and Cost Analytics API cost report. Send the same request again with `page` set to that value, and repeat until the response's `has_more` is `false`. At that point every row has been retrieved. The SDK and the `ant` CLI request every page on their own. This applies to the beta report by claude.ai project and project tag for Claude Enterprise organizations.